**New to scripting here. I want just the tool names from my MCP server so I can feed them to `jq`. How do I make the Inspector's command-line output machine-readable?**

Add `--format json`. The MCP Inspector CLI then writes a single JSON object to stdout with no banners, so everything it emits there can go straight into a pipe:

```bash
mcp-inspector --cli <server> --method tools/list --format json | jq '.result.tools[].name'
```

Swap `<server>` for the way you reach your server, such as `node build/index.js` for a stdio server. If you leave the flag off you get `--format text`, the default, which pretty-prints the output for a person to read.